**Q: Can I give users a week before Claude Desktop forces a restart for an update?**

A week is beyond the allowed range. The policy key `autoUpdaterEnforcementHours` sets the hours before Claude is forcefully restarted to apply a prepared update, and it accepts an integer from 1 to 72. The default is already the maximum of 72, so the key lets you shorten the wait but not extend it. On Windows, a 24-hour limit looks like this:

```powershell
Set-ItemProperty -Path "HKLM:\SOFTWARE\Policies\Claude" -Name "autoUpdaterEnforcementHours" -Value 24 -Type DWord
```

Administrators on Team or Enterprise plans can deploy it as a system policy, and on the Enterprise plan it is also available in Organization settings (beta). Setting this key on a computer counts as a matching policy for the "Auto-updates" organization setting, so the policy wins there.